A contributor browsing the files of Anthropic's Small Business plugin finds sample figures in US dollars throughout and wonders whether they all need rewriting, since the plugin is global. They do not. The plugin's currency and locale rule notes that its reference files carry hundreds of illustrative figures written as `USD 1,240`. These are examples of shape and tone, not output, and they may stay in USD.

The rule governs what a skill emits for a real business, where amounts use the stored `Currency`. It does not govern what a reference file shows as an illustration. When the contributor adds a new worked example, any currency may be used, so a figure such as `AUD 18,400` is acceptable. The rule calls a mix of currencies across the plugin fine and mildly preferable.